The day after enabling automatic model selection, a finance controller at a manufacturing company starts a spreadsheet to ask colleagues by hand whether they have used it. She assumes no built-in report exists.

There is one. Organizations using Auto, the beta model router in unified Claude for Enterprise plans, can track it by going to Analytics and selecting "Auto model" in the sidebar. That page covers how many members and chats use Auto, which models handle those chats, and how usage and spend have changed since it was turned on. An empty page on day one isn't necessarily a fault, because usage and cost data can take up to a couple of days to appear after Auto is switched on. Analytics for Auto also isn't available for some organizations.